**What does the macOS Meeting SDK guide in the Zoom plugin for Claude actually cover?**

The Meeting SDK macOS Guide covers integrating the Zoom Meeting SDK on macOS in four areas: the default and custom user interfaces, authentication, joining and starting meetings, and in-meeting feature controllers. It belongs to the partner-built Zoom plugin in Anthropic's knowledge-work-plugins GitHub repository, where it is stored at `partner-built/zoom-plugin/skills/meeting-sdk/macos/macos.md`. The Zoom plugin as a whole is a Claude plugin for planning, building and debugging Zoom integrations, and this guide is its page on the Meeting SDK for macOS.